**Batch processing for long thinking requests**

Batch processing is the recommended route for Claude API requests that involve a very large amount of thinking. Responses take longer whenever Claude thinks, and once a request has more than about 32,000 tokens of thinking, it can run into timeouts and connection limits. A request expected to pass that rough threshold should be submitted through batch processing.